`stop_sequences=` carries over unchanged when a Text Completions request is ported to the Messages API in the `anthropic` Python SDK, a move that 1.x forces by removing `client.completions.create()`. Its neighbors need edits. The limit once written as `max_tokens_to_sample=` is passed as `max_tokens=`, so `max_tokens_to_sample=256` turns into `max_tokens=256`. A completion requested with `stream=True` is replaced by a call to `client.messages.stream(...)`, and the text is consumed from that stream's `text_stream`.